All outbound AI traffic at Greta's manufacturing company passes through a proxy that her network team operates. While preparing Claude Desktop on 3P (third-party) with Microsoft Foundry, she figures that the proxy makes the details of the Azure resource irrelevant, and she leaves the name out of her setup notes.

She needs to put it back. The setup begins with creating a Microsoft Foundry resource in the Azure portal and recording its **resource name**. The app constructs the endpoint from that name in this form:

```
<resource-name>.services.ai.azure.com
```

A resource called `plant-ai` would therefore give `plant-ai.services.ai.azure.com`. The app can reach Microsoft Foundry through a gateway or proxy that the organization operates instead, which is what Greta wants, but the resource name is still required in that case.